**Is there a way to dump Claude spans to stdout from Go before we pick a vendor?**

*We haven't chosen an observability platform or added OpenTelemetry, but I'd like to see what the Anthropic Go SDK traces.*

Yes. Fetch the OpenTelemetry SDK and its stdout trace exporter in one command:

```bash
go get go.opentelemetry.io/otel/sdk go.opentelemetry.io/otel/exporters/stdout/stdouttrace
```

The first path is the OpenTelemetry SDK, and `stdouttrace` is the console exporter that prints spans. This step is meant for Go applications like yours that don't use the OpenTelemetry SDK yet. The Anthropic SDK itself should be at its latest version, which `go get github.com/anthropics/anthropic-sdk-go/v2@latest` installs. Once you settle on a platform, replace the console exporter with an OTLP exporter that points to it.